The Models API answers one kind of request in the Claude API: it reports the Claude models that are available, together with the details of each. Its endpoint uses the `GET` method on the Claude API's base address, `https://api.anthropic.com`:

```
GET /v1/models
```

The response is the list of available Claude models.